A venture studio's partners run Claude's Research feature in claude.ai before each pitch meeting, and a developer feeds the reports into a team wiki. Several wiki pages came out blank, since the Python importer skips any reply that lists no document.

A Research report can be missing from the `artifacts` array that the Compliance API's Get chat messages endpoint returns for a message. In that case the report's text is in the message's `content`. The importer should fall back to the text blocks there:

```python
if msg["role"] == "assistant" and not msg.get("artifacts"):
    text = "\n".join(
        b["text"] for b in msg["content"] if b["type"] == "text"
    )
```

The type check matters because `content` can also hold `tool_use` and `tool_result` blocks. This endpoint is available only to Claude Enterprise organizations, via a Compliance Access Key carrying `read:compliance_user_data`.